One clinic-scheduling software team inside a larger holding company is building a usage digest for its own Claude Enterprise organization. Management hints that the digest might later include sister companies, and the developer wonders whether the credential can be widened then.

It cannot, because a Compliance Access Key's access is set when it is created. The Compliance API offers two kinds of coverage:

- A single-organization key reaches that organization only. The primary owner or an organization owner makes it on the API settings page in claude.ai (**API** under **Organization settings**).
- A parent-organization key reaches every organization under the parent, the organization that centralizes identity, SSO and SCIM for the tenant. It is created under Centralized Management at admin.claude.com.

A single-organization key suits today's digest. Covering the sister companies with one credential would take a new parent-organization key.